**Mark Pike's writing-style skill**

Mark Pike, Associate General Counsel and a product lawyer at Anthropic, used Claude Skills in two ways: for workflow consistency and for voice and writing style. Skills are files of instructions, scripts and resources that Claude loads dynamically when they are relevant to a task. For the second use, according to Anthropic's December 8, 2025 article "How Anthropic's legal team cut review times from days to hours with Claude," Pike had Claude analyze ten of his recent memos. The aim was for Claude to learn his formatting preferences and what he typically includes in a product legal brief.